The Two Nested Loops are the structure formed by the four competencies of Anthropic's 4D Framework, also called the AI Fluency Framework. Description and Discernment make up the inner loop, which runs inside the work. Delegation and Diligence make up the outer loop, which runs around the work. Each competency therefore belongs to one pair, and the inner pair sits within the outer one.